`agent_toolset_20260401`, the prebuilt toolset of Claude Managed Agents, can be enabled all at once or tuned tool by tool with `enabled: true/false`. The following entry enables everything by default and switches off one tool:

```json
{
  "type": "agent_toolset_20260401",
  "default_config": { "enabled": true },
  "configs": [
    { "name": "web_fetch", "enabled": false }
  ]
}
```

The web tools, `web_search` and `web_fetch`, can additionally be restricted with `allowed_domains` or `blocked_domains`.